**Question:** Vendor form in one tab, company info doc in another. Can Claude in Chrome use both?

**Answer:** Yes, if the two tabs are in the same tab group. Claude in Chrome (the extension that lets paid plan users run Claude in the Chrome browser) can see and work across every tab within one tab group. That gives it a wider context than a single page, so it can reference information in one tab and coordinate actions across several. For your case, put the company info document and the vendor form in the same group, then ask Claude to fill out the form using details from the document. The tab group is what defines the set of tabs Claude works across.